Together, `write:members` and `write:rbac_groups` let an Enterprise Admin API key assign groups on an invite. The first scope is the one that creates and withdraws invites in Claude Enterprise, and the second is the one that manages groups and their membership. An invite that includes group assignments needs both selected on the key. This same pair is also what assigns the `managed` role.